Marcus is building a support-desk tool on the Claude Code SDK. He wants his application to confirm a tool before it runs, to give the launched process its own environment variables, and to keep a record of errors when a run fails.

All three abilities reached the SDK in releases dated July 23, 2025. Claude Code version 1.0.59 added tool confirmation support through the `canUseTool` callback, so Marcus supplies that callback as the place where his code confirms tool use. The same version allowed specifying env for the spawned process, which covers his environment variables. Version 1.0.55 added the ability to capture error logging in the SDK.

Since 1.0.59 is the later of the two releases, it is the earliest version that covers his whole list.